`/submit-pr` is a custom Claude Code command created at Brex. Before executing, it fetches git status, recent changes and related PR (pull request) information.

```
/submit-pr
```

Anthropic's October 2025 article on Brex gives it as an example of Context-Aware Commands, a best practice in which Brex teams built custom commands that automatically load relevant context for Claude Code, Anthropic's agentic coding solution.